# Briefing: the reported evidence on Claude Code's auto mode

Auto mode has a classifier evaluate each action a Claude Code agent wants to take and block those that look potentially harmful. Anthropic's article of August 7, 2026 offered several kinds of evidence about it, and each has a different owner and scope.

**Safety, reported by Anthropic.** The classifier caught more dangerous actions in internal evaluations than developers caught while clicking through permission prompts by hand. Anthropic also said that the classifier's performance held up when third parties red-teamed it.

**Time between interruptions, reported by Anthropic.** Across all Claude Code usage, Claude works 9x longer between interruptions than it did under the previous default. The stated reason is that sessions pause less often.

**Denial rate, reported by a Gusto team.** Martin Emde works on Gusto's AI Dev Tools team. In that team's own analysis, roughly 10% of session transcripts since mid-May 2026 included an auto mode denial, meaning that the classifier blocked an action. The article presents the figure as evidence that the classifier is doing real work without dragging on legitimate tasks. Emde said, "We can see that auto mode blocks at the right time, which gives us the confidence to move quickly."

**A single long run, reported by a Nuro engineer.** Kai Zhou said that he started an agent at 10 p.m., that it ran until 5 a.m., and that it gave him three PRs (pull requests) in the morning. In his view only auto mode enables that kind of workload.